**Q: Any way to get verbose logs when a plugin's MCP server misbehaves? And what am I looking for in them?**

Start Claude Code with debug logging enabled:

```bash
claude --debug
```

The mcp-integration skill in the plugin-dev plugin, which covers adding Model Context Protocol (MCP) servers to Claude Code plugins, names four things to look for in that output: MCP server connection attempts, tool discovery logs, authentication flows, and tool call errors. The skill also makes `claude --debug` the last step of its local testing procedure, where the logs are checked for connection issues after you have tried tool calls from your commands.